**Halting a scheduled agent temporarily or for good**

Halting a cron-driven agent for a while, without cancelling its in-flight sessions or losing the ability to trigger it by hand, is the job of `pause` on a Claude Managed Agents deployment. When the schedule should return, `unpause` picks up at the next scheduled occurrence; whatever was missed during the pause is never run afterwards as a backfill. Ending the deployment permanently is done with `archive`, a terminal action. Anthropic's Sentry triage quickstart describes the three operations this way in its skill.md.